`/managed-agents/webhook` is the outbound route of the Linear × Claude Managed Agents quickstart in anthropics/claude-quickstarts. A `session.status_idled` event arrives there once Claude has run to idle. The bridge then calls `sessions.retrieve`, reads the session's metadata, and posts the reply to Linear with `createAgentActivity`. The handler file, `src/managed-agents-webhook.ts`, runs `beta.webhooks.unwrap`, filters by metadata and posts the reply.